# Design note: platform and data retention for a multiagent Claude Managed Agents build

**Proposed design.** One agent writes release notes and asks an advisor model to review its plan and its final draft. An advisor is a model that the session's primary thread consults mid-turn while it continues to do the work itself. That pattern matches this job: a single worker, with extra judgment at planning and at final review.

**Configuration.** Multiagent features live in the `multiagent` block of the agent's definition. The team plans to use this type, which allows subagents, dynamic workflows and an advisor in combination, each with its own on or off setting:

```json
{
  "multiagent": { "type": "multiagent_20261001" }
}
```

**Platform.** Multiagent orchestration is in beta under the header `managed-agents-2026-04-01` on four platforms: the Claude API, Amazon Bedrock, Claude Platform on AWS, and Claude Models on Google Cloud (Anthropic managed). Amazon Bedrock is ruled out for this design. It has no advisor models, it does not offer `multiagent_20261001`, and `coordinator` is the only type that the block takes there.

**Cost and scope of the advisor.** Consultations are charged at the advisor model's rates, so the estimate needs those rates as well as the main agent's. If subagents are added later, they cannot call the advisor, because that ability belongs to the primary thread alone.

**Data retention.** The feature is not eligible for Zero Data Retention (ZDR). The one exception is self-hosted Managed Agents under Legacy ZDR. Sessions are stateful resources, so a transcript persists until someone deletes it.